**Worked example: fitting AI Fluency for Scientists (beta) into a lab week**

A cell biologist wants to take AI Fluency for Scientists (beta) on Claude Academy but has only short gaps between experiments. She works out whether five weekdays are enough.

*The numbers.* The course has 40 lessons and a total length of about 3 hours. An individual lesson lasts between 2 and 7 minutes. Spreading 40 lessons over five days gives eight lessons a day, and 180 minutes over five days gives roughly 36 minutes a day. Because no lesson exceeds 7 minutes, she can split those 36 minutes across several gaps.

*The format.* Most lessons are hands-on exercises in Claude, so she plans to take them at times when she can actually work in Claude.

*What she gets for the time.* The course awards no completion badge, so her return is what she learns and builds. She will build three things:

- a workspace in which Claude already knows her research, so that she stops explaining it;
- an agent that finds the new papers in her field and reports to her every week;
- a benchmark of five tasks that shows whether a new model is better at her work.

*What carries beyond Claude.* Her lab uses more than one AI tool, so she notes the part titled "Build good habits for working with AI." It teaches seven habits that hold for any task and any AI tool. They are meant to produce better results while the thinking and the decisions remain hers.